**When an AI draft of my center activity falls flat, I usually type "make it better." Is there a smarter way to ask?**

There is. Claude Academy's "AI Fluency for K-12 Educators" course uses "make it better" as its example of what not to write, and recommends a concrete revision prompt instead. Its sample reads:

"shorten the steps in the center directions and add a picture cue for each one"

That prompt identifies the part to change and says exactly what the change should be. In the course's "Differentiated materials challenge" exercise, you write one such prompt, submit it to the AI tool, and then compare the revision to the original.